**I'm writing a parser for the reply after a service account role change. What does a successful response look like?**

On HTTP 200, the Claude API's beta Update Service Account Workspace Member endpoint (`POST /v1/organizations/workspaces/{workspace_id}/service_accounts/{service_account_id}`) returns a `BetaServiceAccountWorkspaceMember` object describing the membership. A sample response with placeholder IDs:

```json
{
  "created_by_actor_id": "created_by_actor_id",
  "implicit": true,
  "service_account_id": "service_account_id",
  "type": "service_account_workspace_member",
  "workspace_id": "workspace_id",
  "workspace_role": "workspace_admin"
}
```

In this sample, `implicit` is a boolean, `type` has the value `"service_account_workspace_member"`, and `workspace_role` holds the role. The remaining fields, `created_by_actor_id`, `service_account_id` and `workspace_id`, carry identifiers.